Why would an access token last ten minutes when the API default is an hour? The question comes from a developer whose crossword-clue generator was connected to the Claude API through the Claude Console's **Connect workload** wizard.

Workload Identity Federation has two different starting values for `token_lifetime_seconds`, the federation rule setting that limits how long a minted Anthropic token lives. The wizard prefills these fields:

```
oauth_scope=workspace:developer
token_lifetime_seconds=600
```

The 3,600-second default applies when an API request omits `token_lifetime_seconds`. Accepting the wizard's prefill therefore gave this rule 600 seconds.

Both prefilled values can be adjusted in the wizard if a workload needs another scope or lifetime; the allowed lifetime range is 60 to 86,400 seconds. The `workspace:developer` scope grants the same access as a workspace API key.